**`CLAUDE_CODE_SYNC_SKILLS` doesn't replace a claude.ai credential**

`CLAUDE_CODE_SYNC_SKILLS`, the environment variable that makes a non-interactive Claude Code run wait for the claude.ai skill list, has no effect on terminal sessions that lack the needed account information. Whether or not it is set, a session doesn't sync claude.ai skills if it has only `CLAUDE_CODE_OAUTH_TOKEN` and no account in `~/.claude.json`. A session with no claude.ai credential at all, such as one with only an API key, doesn't sync either.